A night-shift baker already chats with Claude about recipes and wonders whether the same conversation could also suggest something to listen to while the dough proves. She wants suggestions shaped to her own taste, and she is open to songs one night and spoken audio the next.

The Spotify plugin, listed in the Claude marketplace on claude.com, is meant for this. It brings Spotify into a Claude conversation as a way to discover music, podcasts and audiobooks, with recommendations personal to the listener. Its listing carries the tagline "Music and podcast recommendations, just for you."

To start, she opens the plugin's page at claude.com/marketplace/plugins/spotify and selects "Add to Claude", which opens in a new tab. After that she simply asks for what she would like to hear.